Link status, shown on a platform's User profiles page in the Claude Console, is one of two ways to learn that a customer has unlinked under linked billing (beta). The other is a 403 error on a customer-paid request, although a 403 can also mean that the customer can't be billed for another reason. Anthropic sends the app no notification of an unlink. A status of Linked says only that the link exists; a request can still be refused, for example when the customer is out of credit or has reached a spend limit.